**Since federated Claude API tokens expire quickly, a compromised identity provider isn't a big deal, right?**

It is a big deal. With Workload Identity Federation, Anthropic issues access tokens based on JWTs that your identity provider (IdP) signs, so federated authentication is exactly as strong as that upstream provider and no stronger. Short token lifetimes limit the harm when a token leaks, but federation by itself is not a complete security solution.

Build defense in depth with controls your IdP already supports. Workload identity binding, conditional access, and audit logging are the ones to pair with federation.